Compaction on Claude Platform summarizes older context as a conversation or task approaches the context window limit. This has two effects. First, it extends the effective context length of long-running work. Second, it keeps the active context small by swapping older content for a concise summary, which matters because response quality degrades as a conversation grows. The automatic variant, threshold compaction, is in beta.